On Claude Platform on AWS, the URL for listing Managed Agents deployment runs, `https://aws-external-anthropic.$AWS_REGION.api.aws/v1/deployment_runs`, contains a region but no workspace. The workspace ID travels in a request header instead, whereas Google Cloud (Anthropic managed) puts it in the URL path. A curl call to the beta List Deployment Runs endpoint on AWS reads the ID from `ANTHROPIC_AWS_WORKSPACE_ID` and sends it as `anthropic-workspace-id: $ANTHROPIC_AWS_WORKSPACE_ID`.